`sdk_host.screen_read` appears on Claude Code's `claude_code.host.mobile_simulator.action` OpenTelemetry event (v2.1.213 or later) for some iOS Simulator calls in Claude Desktop that ask to read the screen after the action. It shows whether the read gave Claude the accessibility tree, which lists the elements and text on the screen. The values `"agreed"`, `"changing"`, `"spinner"` and `"unchanged"` mean Claude got the tree. The values `"failed"`, `"stopped"` and `"two_screens"` mean it didn't. The event never includes the tree's contents.